A project archived this morning shows as `archived` even in a report for a day when it was in use, since the state reported is the current one. The other value today is `active`, null means deleted or unresolvable, and further values may appear. A missing name can mean the project is unnamed, private, deleted or unresolvable, while the tagged `chan_...` identifier is still there. In the Claude API's beta Get Project Usage response (`GET /v1/organizations/analytics/projects`, Claude Enterprise, `read:analytics`), these fields are `project_status`, `project_name` and `project_id`.